A `cache_miss_reason` of a `*_changed` type (`model_changed`, `system_changed`, `tools_changed` or `messages_changed`), returned by cache diagnostics on the Claude Messages API alongside a low or zero `usage.cache_read_input_tokens`, means the request changed from the one named in `previous_message_id`. The remedy is to fix the cause that `type` indicates. For example, this result with zero cache reads points at the system prompt:

```json
"diagnostics": {
  "cache_miss_reason": {
    "type": "system_changed",
    "cache_missed_input_tokens": 41850
  }
}
```